**`--max_cpus`, `--max_memory` and `--max_time` in the nextflow-development skill**

`--max_cpus`, `--max_memory` and `--max_time` are the resource-limit flags that the nextflow-development skill shows for an nf-core pipeline run. They are to be added only if needed. The skill, part of the bio-research plugin in Anthropic's knowledge-work-plugins repository, gives this example in Step 5 (Configure & Run), with the memory and time values in single quotes:

```bash
--max_cpus 8 --max_memory '32.GB' --max_time '24.h'
```